**We've run on-call rotations for years, and the slowest part is always the first few minutes after an alert, when nobody knows where to look. Does the Bronto connector for Claude help with that?**

It has a feature aimed at that moment. With the Bronto connector, Claude can attach an investigation playbook to a monitor, and the playbook runs when the monitor fires. Bronto's listing in the Claude marketplace gives the purpose as letting on-call start "from a diagnosis rather than a blank page." That benefit is Bronto's claim. Monitors that Claude creates through the connector always begin muted, so nobody is paged until you have reviewed the monitor in Bronto.